**I saw "Dreams" in a list of Claude Managed Agents features and laughed. What is it really? Could it tidy up my agent's messy notes?**

That is close to its purpose. A dream in Claude Managed Agents is a job with two inputs and one output. It reads a memory store, which is the collection of text documents that an agent reads and writes to keep information across sessions, and it reads transcripts of past sessions. From those it writes a new, reorganized memory store.

Note that the result is a new store. If your agent's notes have become disordered after many sessions, a dream gives you a reorganized version that draws on both the notes and the session transcripts.